**Does an agent have to be rebuilt for each user request?**

No. Once made, a Claude Managed Agents agent persists, and any number of later sessions can refer to it by ID. A Ruby web application that handles a thousand requests needs only the one agent that it made during setup, along with that agent's saved ID. The request handler calls `client.beta.sessions.create` with the ID. Placing `client.beta.agents.create` in that handler is a mistake; for production use, the create call is part of setup.